An operations lead at a small consultancy has to pick an AI model for research work and wants to know which criteria a similar firm used. Audience Strategies, which produces the "State of Electronic Music" report, evaluated multiple AI models and chose Claude. Anthropic's case study gives three deciding factors. The first was an extensive context window, which let the team process entire interview transcripts; founder David Boyle said, "We can input vastly more information—more interview transcripts, strategy documents, and research pieces." The second was Claude Projects, shareable projects whose knowledge files were live-linked to the latest version of Google Docs, which supported a distributed team. The third was a natural writing style: to the team, the output felt human rather than artificially structured.